The clinical-trial-protocol skill, found in Anthropic's anthropics/healthcare repository, has Claude arrange supportive care in protocol Section 6.2 by toxicity type. Hematologic care covers indications for the growth factor G-CSF and transfusion thresholds. Gastrointestinal care covers antiemetics, antidiarrheals and nutritional support. Immune-related care, for immunotherapy, covers corticosteroid protocols and additional immunosuppression. Organ-specific toxicities get targeted management strategies. The skill also requests criteria for re-challenge after a toxicity resolves, along with the conditions where re-challenge is contraindicated.